**How an LLM judge grades a RAG system end to end**

Retrieval augmented generation (RAG) lets Claude answer questions from a knowledge base by retrieving relevant documents first. The Claude Cookbook guide "Retrieval augmented generation", published July 2, 2024, tests such a system end to end on 100 questions. In the recorded run, Claude 3 Haiku wrote each Generated Answer, and Claude 3.5 Sonnet acted as the judge that compared it with a reference called the Correct Answer.

The judge replies in XML and gives its reasoning ahead of its decision:

```xml
<content>
<explanation>...</explanation>
<is_correct>true</is_correct>
</content>
```

Claude 3.5 Sonnet graded on substance. An answer passed if it neither contradicted the Correct Answer nor left out critical information. Added detail, a different format, small changes of wording and a missing minor detail did not count against it.

Two verdicts from the run show this standard at work. One question asked where API rate limits can be viewed. Both answers pointed to the Rate Limits tab in Anthropic's console, but one called it the "Developer Console" and the other the "Claude Console". The judge treated the difference as minor wording and marked the answer correct.

Another question concerned a console release. The Correct Answer said that the Usage, Cost and Rate Limits tabs were released in the Developer Console on June 27, 2024, showing API usage, billing details and rate limits. The Generated Answer gave the date and those three kinds of information without naming the tabs. Claude 3.5 Sonnet called the tab names a minor detail and returned `true`.